**The wrong links on an onboarding page**

An office administrator at an engineering firm is writing a welcome page for staff joining the firm's Claude subscription. Under "Terms that apply to you" he pastes links to Anthropic's Consumer Terms of Service and Privacy Policy.

Those links would mislead his readers. The firm is on the Enterprise plan, and Enterprise and Team plans are Claude for Work. Neither the Consumer Terms of Service nor the Privacy Policy applies to use of the Claude for Work plan where Anthropic acts as the data processor.

His page should instead say that use of a Claude for Work account is governed by the agreement between Anthropic and the firm. It should point staff to the firm's Primary Owner, the designated manager of Work accounts and their data, for details of that agreement.